A person on Claude's Free plan cannot use the Fable family of models, because access requires a paid subscription. Any paid tier qualifies, whether Pro, Max, Ultra, Team, or Enterprise. Choosing among the versions does not change how the plan handles them, since the same plan rules cover all three. The models in question are Claude Fable 5.2, Claude Fable 5.1, and Claude Fable 5.